Revocation by stored `connection_id` completes a partial unlink in Linked billing (Claude Platform OAuth, beta). When the Claude API's `POST /v1/user_profiles/{id}/unlink` returns `503`, only some connections might have ended. Send one request to `auth.claude.com` for each ID stored before that failure. In Python:

```python
import os
from pathlib import Path

import httpx2  # comes with the Anthropic SDK

connection_id = "ocon_01HV9Z"  # stored before the failed unlink
assertion_file = Path(os.environ["CLIENT_ASSERTION_FILE"])

response = httpx2.post(
    "https://auth.claude.com/v1/oauth/revoke",
    json={
        "connection_id": connection_id,
        "client_id": "clid_01ABcDeFgHiJkLmNoPqRsTuV",
        "client_assertion_type": "urn:ietf:params:oauth:client-assertion-type:jwt-bearer",
        "client_assertion": assertion_file.read_text().strip(),
    },
    timeout=10,
)
if not response.is_success:
    raise RuntimeError(f"Revoke failed: {response.status_code} {response.text}")

print(response.json()["revoked_connection_ids"])
```

`CLIENT_ASSERTION_FILE` names the file holding your client assertion JWT. This works at any time and leaves newer connections untouched.